**The sample spawn script runs Docker with `--rm`. Won't that throw away everything the agent produced?**

Files in `/workspace` survive, because that path is a mount of a host directory. The example script for Claude Managed Agents (beta) creates one directory per session and mounts it when it launches the sandbox:

```bash
mkdir -p "/host/outputs/$ANTHROPIC_SESSION_ID"
# option on the docker run command:
#   -v "/host/outputs/$ANTHROPIC_SESSION_ID":/workspace
```

Once the sandbox exits, collect the session's deliverables from that directory. The `/host/outputs` part is your choice, so substitute a host directory that suits you. Expect more than the finished work in there: the mount also picks up the downloaded `skills/` tree and any intermediate files from the session.